Every request in a multi-turn Claude API conversation, the first one included, must carry diagnostics data if a Go program wants prompt cache diagnostics. Turn one sends null with `param.Null[string]()`, since an empty struct would transmit nothing. From turn two on, the request points at the preceding message:

```go
diag := anthropic.DiagnosticsParam{PreviousMessageID: param.Null[string]()}
// after a response named previous has arrived:
diag = anthropic.DiagnosticsParam{PreviousMessageID: anthropic.String(previous.ID)}
```

The Claude Go SDK takes this value in the request's `Diagnostics` field.